**Copying over SSH doesn't reach the clipboard in iTerm2**

When you select text in a remote Claude Code session that uses fullscreen rendering (a research preview) and nothing arrives on your clipboard, the terminal may be refusing the copy. In iTerm2, either run Claude Code's `/terminal-setup` command or enable the option yourself at Settings → General → Selection → Applications in terminal may access clipboard. What iTerm2, like some other terminals, blocks by default is OSC 52, the escape-sequence mechanism Claude Code falls back to over SSH.